The SDK's major version determines the Claude API version in the Anthropic Python SDK. No request to the Claude API goes without an API version, and the `anthropic` package uses whichever one was current on the release of the major version you have installed. As an example of the pairing, version 2.0.0 of the SDK was the first to use API version `2026-10-21`.